# How to prepare an AWS account for the Claude Security GitHub Action

The Claude Security plugin for Claude Code ships a GitHub Action that scans code for vulnerabilities, and it can send its model requests through Amazon Bedrock. The job signs in with OIDC, meaning that GitHub issues a token and AWS exchanges it for temporary credentials. These steps prepare the AWS side of that exchange.

1. **Unlock the models as an AWS admin.** Submit Anthropic's use case form, then accept each model's offer with `aws bedrock create-foundation-model-agreement`. An admin has to do this because the job's IAM role cannot. For Fable, set the data retention mode named in AWS's model card first.
2. **Check for an IAM OIDC identity provider for GitHub.** If the account has none, create one with the provider URL `https://token.actions.githubusercontent.com` and the audience `sts.amazonaws.com`.
3. **Create an IAM role used by this job alone.** Its trust policy trusts the provider and requires three `StringEquals` conditions. Every key begins with `token.actions.githubusercontent.com:`.
   - `aud` must be `sts.amazonaws.com`.
   - `repository_id` must be the repository's numeric ID, which is the second value printed by `gh api repos/OWNER/REPO --jq '.owner.id, .id'`.
   - `sub` must list each full subject. These are `<subject>:pull_request`, plus `<subject>:ref:refs/heads/<branch>` for every branch of a scheduled or manual scan, where `<subject>` is the repository's OIDC subject prefix.
4. **Set the role's maximum session duration.** Use 4 hours, which pairs with `role-duration-seconds: 14400` in the workflow. If you use the scheduled scan sample, use 6 hours, which pairs with `role-duration-seconds: 21600`.
5. **Record the role's ARN** in a variable named `AWS_ROLE_TO_ASSUME`, which the workflow's sign-in step reads.

The role also needs its single Bedrock permissions policy before a scan can call a model.